# How to check whether prompt caching pays off for a repeated prefix on the Claude API

Prompt caching lets the Claude API reuse a part of the prompt that it has already processed, lowering both latency and cost. These steps use a 100,000-token product manual sent to Claude Opus 5.6, whose base input price is $4 per million tokens.

1. **Find the repeated content.** Good candidates are a large system prompt, a document or a conversation history. Uncached, the manual costs $0.40 on every request.

2. **Price the write.** A cache write is charged when content is first stored. The 5-minute write is 1.25x base input ($0.50 here), and the 1-hour write is 2x ($0.80).

3. **Look up the model's read multiplier.** A cache read, or hit, is charged when a later request retrieves the content.
   - 0.025x applies to Claude Fable 5.2 and Mythos 5.2 ($0.20 per million tokens) and to Claude Fable 5.1 and Mythos 5.1 ($0.25).
   - 0.05x applies to Claude Opus 5.6 and Opus 5.5 ($0.20) and to Claude Sonnet 5.6 and Sonnet 5.5 ($0.10).
   - 0.1x applies to all remaining models, for example Claude Fable 5, Opus 5 and Sonnet 5.

   One read of the manual on Claude Opus 5.6 therefore costs $0.02.

4. **Compare totals.** Two requests cost $0.80 uncached, $0.52 with the 5-minute cache and $0.82 with the 1-hour cache. Three requests cost $1.20 uncached and $0.84 with the 1-hour cache. This matches the general rule that the shorter cache saves money after one read and the longer cache after two.

5. **Match the duration to the gaps between requests.** The cache is valid for 5 minutes or for 1 hour, and a read carries the duration of the write that came before it.